**Briefing: the Treblle plugin in the Claude plugin marketplace**

Treblle is one of the plugins listed in the Claude plugin marketplace, at claude.com/marketplace/plugins/treblle. Its listing sums it up in a single line: "Read-only access to your Treblle APIs, requests, endpoints, customers, incidents, specifications, and governance reports."

*Scope.* Seven kinds of Treblle data are named in that line: APIs, requests, endpoints, customers, incidents, specifications and governance reports. The term "read-only" applies to all seven. It means that the plugin's access is for viewing these records rather than for changing them.

*Classification.* The marketplace files the plugin under two categories, Engineering and APIs. Its developer tier is Verified. According to the marketplace, "Verified plugins come from developers whose identity Anthropic has verified," so the label is a statement about who the developer is.

*Contents.* Under the heading "What's included", two components appear. The first carries the same name as the plugin, Treblle, and is marked "Runs on your computer". The second is named api-discovery. Because the plugin and its first component share a name, it helps to keep them apart: the Treblle plugin is the whole package, and the Treblle component is the part of it that runs on the user's own machine.

*Getting it.* The listing page has an "Add to Claude" link, which opens in a new tab.